Picture a response in which Claude calls a custom tool and also the wait tool used with async tools. The application answers the custom tool, overlooks the wait call, and sends the request to the Claude Messages API. It fails, because all calls of a response must be answered in the following message. It would fail as well if both results were present but a line of text stood in front of them. Put the results first and other content afterward. Both mistakes produce the same 400: `` `tool_use` ids were found without `tool_result` blocks immediately after ``.